**Deleting remote transcripts in two places**

Folders starting with `ssh-` inside a device's `~/.claude/projects/` hold local copies of transcripts whose originals are on another machine. The originals are in `~/.claude/projects/` in the SSH user's home directory on the remote host, and attached files are in `~/.claude/uploads/` there. Clearing one location leaves the other intact, so both need deleting. This layout applies to SSH remote sessions in Claude Desktop on third-party (3P).